`stop_reason.type` and `stop_details.type` are the two fields that reveal a refused turn in Claude Managed Agents, which is in beta. Both are read from the `session.status_idle` event, which ends the turn in the session's stream as the session goes idle. The turn counts as refused if either field is `"refusal"`. One field alone is not reliable: on a refused turn `stop_reason.type` can be `"end_turn"`, and `stop_details` can be `null`.